A connected GitHub organization, for Claude Tag Bundle repositories, is defined by its host. On github.com, the organization has Claude's GitHub App installed and is connected in claude.ai. On a GitHub Enterprise host that is set up in claude.ai, the organization has that host's GitHub App installed. The definition applies in the Claude Tag API, which is in beta for Claude Enterprise organizations only.